You retired a worker and revoked its environment key, and later you restored a self-hosted Claude Managed Agents backup taken before that revocation. The key is valid again, since the restored database holds environment keys as they were at backup time. To disable it a second time, change to the old archive's top directory, find the `env_...` and `etok_...` IDs, and pipe your API key into `cma-server-admin revoke-key`:

```bash
echo "$ANTHROPIC_API_KEY" | ./cma-server-admin revoke-key \
  -base-url http://127.0.0.1:8400 -env <env_... ID> \
  -key-id <etok_... ID> -key-file -
```